Priya runs nightly jobs that send product reviews to Claude for an online furniture shop. After several months she has a long record of old jobs whose output she has already copied into her own database, and she wants to remove them from the Claude API.

Each of those jobs is a Message Batch, and the Message Batches API has an endpoint for removing one. She sends an HTTP `DELETE` request with the batch's ID in the path:

```
DELETE /v1/messages/batches/{message_batch_id}
```

One condition applies: a Message Batch can only be deleted once it has finished processing. Priya's completed jobs from earlier nights qualify. Tonight's job, which is still running, does not. To delete that one she would first have to cancel it.